`Anthropic::BetaAutoResumeMiddleware` is a beta middleware in the Anthropic Ruby SDK that finishes turns that stop early, so that one call returns the whole turn. When a response stops at `max_tokens`, the server timeout or `pause_turn`, the middleware sends another request that continues where the response stopped. Add it when you create the client:

```ruby
client = Anthropic::Client.new(middleware: [Anthropic::BetaAutoResumeMiddleware.new(max_resumes: 3)])
```